RFC 7523, JWT client authentication, covers these Claude Platform OAuth (beta) endpoints:

- Pushed authorization request (PAR): `https://auth.claude.com/v1/oauth/par`
- Token: `https://auth.claude.com/v1/oauth/token`
- Revocation: `https://auth.claude.com/v1/oauth/revoke`

`auth.claude.com` uses a variation of the `private_key_jwt` method in which your identity provider, not your app, issues and signs the client assertion, a short-lived JWT. Credentials go in the `POST` body and are rejected in a URL query string. A confidential client can use a client secret instead of the assertion.